**When a big search crowds out the real work**

Tomás has inherited a large logistics codebase. Every time he asks Claude Code to trace how shipments get priced, pages of file contents pile into the conversation where he is trying to fix a bug. He also has three unrelated questions he would like investigated at once.

Subagents address both problems. A subagent is an assistant with its own context window that takes a delegated task and returns a summary. Tomás can ask Claude to hand the pricing exploration to one, which keeps it out of his primary context, and he can use several for parallel research.

One boundary matters: a subagent stays inside the session that spawned it. If Tomás has a second Claude Code session open in another terminal and wants findings passed to it, he uses cross-session messaging instead.